The operations director at a sheet-metal fabrication shop keeps hearing her estimators complain about paperwork. She wants to know whether the company's Claude account can take on some of it, and whether their plan qualifies.

Anthropic announced in the Claude changelog that Claude for Manufacturing is now available, and that it can be installed on Team and Enterprise plans. Those are the two account types the announcement lists. Claude for Manufacturing is a plugin for Claude, with 17 skills and four connectors, that drafts quotes, quality reports, and supplier requests from the systems a company already runs.

Her first step is to check which plan the company holds. If it is Team or Enterprise, she can install the Claude for Manufacturing plugin and tell Claude, “Set us up.”